**A plugin scan check that silently stops matching**

If a Python check for a plugin scan reason such as `credential-exposure` quit firing after an upgrade, without any error, the likely cause is a spelling change from 2026-12-14. Version 2.21.0 of the Anthropic Python SDK switched those values from hyphenated kebab-case to underscored snake_case and turned the field into an enum. Update each comparison to the new spelling wherever the code reads `content_scan.reason`.

```python
exposed = content_scan.reason == "credential_exposure"
```